A climbing gym's route-setting assistant was built on a preview shape of Claude Managed Agents. Its setting guidelines sit in one enormous prompt, and notes about each wall are kept in a text file that a developer maintains by hand.

Three parts of Claude Managed Agents apply. Skills have a packaging and loading model, which gives the guidelines a packaged form to move into. Memory is a resource with its own scoping and lifecycle, making it the candidate for the wall notes. The developer should take that scoping and lifecycle into account when deciding how to organize them.

The older code has a way forward too. Migration paths lead from earlier APIs and preview shapes to GA (generally available) managed agents.